Before a participant edits anything, the executive-support agent in anthropics/agent-sdk-workshop already has three tools and two sub-agents to delegate to. Its sub-agents are `writer` and `summarizer`, and its tools are `memory`, `knowledge` and `schedule`. That set is the starting config of the Chief of Staff Agent breakout, and it is the baseline for the component selection experiments carried out in `config.py`.